**Working with plugin installation settings in the Anthropic Rust SDK**

*Hi all! I'm building an admin tool in Rust and need to view, change and clear the installation settings of one of our organization's plugins. I can't spot a `delete` method. What's available?*

The removal method is named `remove`. The resource is `client.organization().plugins().installation_settings()`, and it has three methods:

- `update(InstallationSettingUpdateParams)` sends `POST /v1/organizations/plugins/{plugin_id}/installation_settings/{target}` and returns `PluginInstallationSetting`.
- `remove(InstallationSettingRemoveParams)` sends `DELETE /v1/organizations/plugins/{plugin_id}/installation_settings/{target}` and returns `DeletedPluginInstallationSetting`.
- `list(InstallationSettingListParams)` sends `GET /v1/organizations/plugins/{plugin_id}/installation_settings` and returns `Page<PluginInstallationSetting>`.

Awaiting each call gives the listed type. `update` and `remove` address one setting through `{plugin_id}` plus `{target}`, while the path for `list` carries only `{plugin_id}`.